A farm cooperative's repository holds the instructions that Claude follows when preparing harvest reports, and dozens of contributors push to it. When an odd line appears in a bundled script, the maintainer sees a name beside the change but wants firmer evidence of where it came from. Asking around in chat has been the workaround.

These instruction folders are Agent Skills, each a directory with `SKILL.md` and any bundled files. To ensure provenance, meaning a trustworthy record of a Skill's origin, use signed commits in the repository that stores the organization's Skills.

The cooperative therefore has its contributors sign their Git commits to the Skill repository. Signing is one half of integrity verification for Skills. The other half is computing checksums of reviewed Skills and verifying them at deployment time.